An `error.type` of `"agent_archived_error"` shows up on a deployment run when the agent behind a Claude Managed Agents (beta) scheduled deployment references a subagent that has been archived. The next cron trigger records this failed run and pauses the deployment. Recovery has three steps: update the agent so that the subagent is removed or replaced, update the deployment so that it uses the agent's latest version, and then unpause it.